**Q: Minimum setup for the Contract Reasoning documents server?**

Node.js ≥ 22.13 on your PATH. The documents server is the local engine of the Contract Reasoning skill in Anthropic's Claude for Healthcare plugin, and it checks for Node.js when it starts. If Node.js is missing or the version is too old, the server says so plainly.

Apart from that requirement, the server runs with no install step at all. The one extra package, an extractor called liteparse, has to be installed only when the contracts include scanned documents or Office formats.